# Subtracting, Adding and Measuring Again: A Textbook Passage on Claude API Latency Results

By the time a measured latency search picks its winners, it has weighed many latency changes for a Claude API workload on an eval. It holds two results: the best at no more than today's cost per task, and the best within the cost limit. Each result is a configuration (a model, effort and thinking setting) carrying a set of other changes. Two stages follow the choice. One works out what each kept change contributes, and the other produces the numbers that the report gives.

The first stage probes a result from both sides, in the same passes that run the result itself. On the subtracting side, every kept change is removed once. On the adding side, every change that was left out of the combinations, and every one that has not yet met the eval, is switched on once.

Subtraction yields the share of a kept change: how far the result's seconds, quality and cost per task move when that change alone is taken away. A share therefore has three parts. Because changes interact, the shares under a result may total more or less than its whole gain over the baseline, the current setup.

The second stage is the final re-run, a fresh full pass that contains the baseline, both results and up to two ties of each. A full pass covers the whole eval less any tasks set aside, and where tasks were set aside, the final re-run is done on those. The figures from this pass are the ones reported, and the user makes the decision.